**Comparing Two Input-Token Limiter Types for Claude API Workspaces**

The Claude API's beta workspace rate limits distinguish two ways of counting input tokens per minute. They differ in how they treat cache reads, meaning input tokens that a request reads from the cache.

| | `input_tokens_per_minute` | `input_tokens_per_minute_cache_aware` |
|---|---|---|
| Cache reads | Counted, along with every other input token | Not counted |
| Relation to the organization's limit when set on a workspace | Applies alongside it | Applies alongside it |

The first row is the substantive difference. A limiter of type `input_tokens_per_minute` counts all input tokens, with no exception for those read from the cache. A limiter of type `input_tokens_per_minute_cache_aware` leaves cache reads out of its count. According to Anthropic's API reference, the organization's input-token limit on current models usually has the cache-aware type.

The second row is what the two types share. Whichever of them a workspace limit uses, it does not replace the organization's limit. The workspace limit and the organization limit are both in force.

Taken together, these rules mean that a workspace and its organization can be counting the same traffic differently. If the workspace limit is `input_tokens_per_minute`, cache reads add to its total even when they add nothing to a cache-aware organization limit. The workspace limit can therefore reject requests that read mostly from the cache while the organization's limit still has room.